**Built-in commands and same-named skills in Claude Code**

A built-in command such as `/usage` can be replaced by a skill of your own, meaning a folder with a `SKILL.md` at the enterprise, personal, or project location. This holds in a local terminal session of Claude Code, and it covers the command's name but not its aliases. A project skill named `usage` replaces `/usage`, while `/cost`, the built-in alias, continues to run the built-in command.